The `roles/claude.admin` IAM role is the one to open the Claude Console with when you enable HIPAA readiness on Claude Models on Google Cloud (Anthropic managed). The organization must also have active negotiated pricing with Anthropic and no zero data retention (ZDR) arrangement. Allow a day or more after pricing takes effect for the **HIPAA compliance** card to appear. If a requirement isn't met, or the card stays absent, contact your Anthropic account representative or the Anthropic sales team. Enabling HIPAA readiness is permanent.